**`options.mcpServers`: how long the first turn waits**

Servers passed in `options.mcpServers` of the Claude Agent SDK hold the first turn in two ways. For a stdio, HTTP, or SSE Model Context Protocol (MCP) server with no cached tool list that doesn't provide the `permissionPromptToolName` tool, the turn waits until the server connects or fails, and the connection times out after `MCP_TIMEOUT` (30 seconds by default). For an in-process SDK server, one that executes within the application, the turn waits until it connects and lists its tools, with each connect attempt timing out after `MCP_TIMEOUT`.